**`file` and `github_repository` resources: `cloud` versus `self_hosted`**

`file` and `github_repository` are session resource types in Claude Managed Agents (beta). In a `cloud` environment, Anthropic mounts them into the container it runs. A `self_hosted` environment, where the container is on your infrastructure, gets no such mounting. There you pass pointers to the content through `sessions.create(metadata={...})`, and your orchestrator fetches the files or clones the repository before dispatching the work.